**Agent SDK workshop breakouts: what values can go in `TOOL_CATEGORIES`?**

Six categories are available: `schedule`, `knowledge`, `support`, `ops`, `code` and `memory`. A tool category is a named group of pre-built tools, and in the Agent SDK workshop (anthropics/agent-sdk-workshop) you enable categories by listing them in your breakout's Python `config.py`:

```python
TOOL_CATEGORIES = ["support", "knowledge"]
```

Choose by the job. `schedule` suits chief-of-staff and executive-assistant agents, `knowledge` suits any agent that cites internal docs, and `support` covers customer support and account management. For SRE and incident response there is `ops`, for codebase exploration there is `code`, and `memory` fits anything that should improve over time. All six are on the menu in every breakout.